Sharing work early is how many projects at Anthropic begin, the company said when it announced Claude's Explore page. An employee puts something in Slack, frequently unfinished; colleagues try it, ask how it works, and some go off and build versions of their own. Artifacts, which people create by describing them to Claude, are part of this sharing, and the team that builds them holds its weekly meeting inside one. The project Anthropic named as having begun as an engineer's short demo, posted for feedback, was Claude Code.